**Making a vendor memo actionable and verifiable**

Procurement needs a decision, while security and legal need a quick way to check findings without going through all of the vendor's documents again. One prompt to Claude Cowork can serve both groups. For procurement, request a "clear go or no-go" plus "required mitigations with owners." For the reviewers, tell Claude to "cite the source document and section," which ties each finding to a specific SOC 2 page or data processing agreement clause.